`thinking.display` accepts the value `"titles"` on the Claude Messages API, and that value turns on thinking titles. A title is a short status line stating what Claude is working on, and titles stream during the thinking, so an interface has progress to show through long reasoning. The feature is in beta: every request that uses it must send the `thinking-display-titles-2026-12-01` beta. When the header is absent, `"titles"` produces a 400 error. The request also has to be streamed for titles to arrive.